**Q: I already pay for a Claude subscription and don't have an API key. Can my GitHub workflow use the subscription somehow?**

It can. The Claude Code GitHub Action has an input named `claude_code_oauth_token` for authenticating with a Claude subscription. Generate the OAuth token by running this command:

```bash
claude setup-token
```

Save the token as a GitHub Secret rather than committing it, then reference that secret in the `claude_code_oauth_token` key under `with:` in the `anthropics/claude-code-action` step. With this input set, `anthropic_api_key` isn't required. Runs use your subscription instead of API billing, though they still consume GitHub Actions minutes.